**Q: I'm new to Claude Managed Agents and keep mixing up sessions, memory stores and Dreaming. How do they relate?**

A: Anthropic's "Agents that remember" workshop (Code with Claude 2026) places all three on one spectrum that runs from "cheap, live" to "batch, distilled." A session sits at the cheap, live end: it is an isolated context, and nothing persists from it. In the middle is the memory store, a persistent filesystem that the agent reads and writes across sessions. Dreaming is at the batch, distilled end. It reads transcripts and writes a new store, which the workshop labels "consolidated recall." The workshop builds them up in that order, starting with an agent that forgets between sessions.